**The user profile on a customer's EFS bucket**

A customer's user profile, which Anthropic approves after you onboard the customer, must be set at the time you connect that customer's bucket for Enterprise Frontier Safeguards (EFS) on Claude Platform. It cannot be added afterward. Leaving it out has a real consequence: data from your other customers can end up in the bucket. In the Admin API the field is `user_profile_id`, and in the Claude Console you select the profile in the **Connect storage** dialog box.